A backend developer wrote a script that sorts his gateway's Office traffic by device. It keeps failing on a handful of very short requests that have no device label, no session, and no add-in name.

Claude for M365 sends requests like these on purpose. They are short test requests that check which models and features the endpoint supports, such as web search and code execution. Ordinary requests for a model response carry the add-in's name, a random device identifier, and a session ID, plus the user's account ID with a Claude account sign-in. The test requests carry none of these values.

His script should allow for all of the identifiers being absent on such requests and put them in a separate bucket, because they hold no device identifier or session ID to sort by.